**Before I blame our mail server: how do I tell whether risk detection owed us an email in the first place?**

On a self-hosted Claude Managed Agents server, an email about flagged sessions is due only when a daily check finds new high-risk sessions. No email comes from a check that failed or reached the spend limit, and if a restart failed the daily check, the email waits for the next daily check. Sessions that a daily check found while the server had no `mail` settings are never emailed about.

If an email really was due, test delivery. Send a test email, and then search the server log for two strings:

- `risk detection email`
- `refused some addresses`